A hosted checkout URL can reach the customer without the model handling it: the store's back end supplies the link, and the host displays it. Confirmation of a purchase rests with the customer, who approves a staged summary inside the store's app. This is the checkout hand-off used by the shopping agent in the open-source Claude for commerce blueprint.